Where an MCP server will run decides which transport it should use. A web service, a server reached remotely, or one serving multiple clients points to Streamable HTTP, while a command-line tool, a local development setup, or a server integrated as a subprocess points to stdio. The Node/TypeScript guide in Anthropic's mcp-builder skill gives this selection rule and names these as the two main mechanisms of `@modelcontextprotocol/sdk` v1, the version it covers for projects that already depend on it.